Some private Model Context Protocol (MCP) servers don't suit hostname-based access in self-hosted Claude Managed Agents: their DNS records belong to someone else, or their address falls outside `10.0.0.0/8`, `172.16.0.0/12`, and `192.168.0.0/16`. Reach these by IP address. The address has to appear in the MCP server's certificate, and it is what the agent's MCP server URL uses as its host. Before that, allow it by listing the address in `mcp.allowed_hostnames` and applying the settings change.